A freelance developer named Tomás had told his agent in the prompt to "reply only in JSON." Sometimes a field was missing or a brace was unclosed, so he wrapped every call in a loop that caught parse errors and asked again.

Structured outputs in the Claude Agent SDK make that loop unnecessary. The developer defines a schema, meaning the expected fields and types of the answer, and the model's JSON is validated against it. When the output doesn't match, the SDK itself tells the model to retry. The retry happens inside the SDK, so the developer never sees malformed JSON. Tomás can define the schema, pass it to his agent, and delete his hand-written catch-and-retry code.